The Messages API can refuse async tools while a Claude Managed Agents (beta) session is running, either for the thread's model or for the organization. Recovery takes two steps: an interrupt to end the agent's open scripts, followed by a new session. That session omits async tools, or uses a supported model when the model was the problem. On the stream, the refusal is reported as `model_request_failed_error`, a type that unrelated model request failures also carry.